Which models can give planning help to a podcast show-notes writer built on `claude-sonnet-4-6`? Its developer wants to trial several before choosing one. The Claude API advisor tool (beta, header `anthropic-beta: advisor-tool-2026-03-01`) lets the request's model, called the executor, consult a second model named in the tool definition.

`claude-sonnet-4-6` and `claude-haiku-4-5` executors have the widest choice, with 17 valid advisors:

- `claude-mythos-5-2`, `claude-mythos-5-1`, `claude-mythos-5`
- `claude-fable-5-2`, `claude-fable-5-1`, `claude-fable-5`
- `claude-opus-5-6`, `claude-opus-5-5`, `claude-opus-5`, `claude-opus-4-8`, `claude-opus-4-7`, `claude-opus-4-6`
- `claude-sonnet-5-6`, `claude-sonnet-5-5`, `claude-sonnet-5`, `claude-sonnet-4-6`
- `claude-haiku-5-5`

Each trial changes one field and should start a new conversation:

```json
{"type": "advisor_20260301", "name": "advisor", "model": "claude-opus-4-6"}
```

`claude-haiku-4-5` is absent from the advisor list. An advisor that requires data retention, such as Claude Opus 5.6, returns a 400 when the organization doesn't meet that requirement; `claude-opus-5-5` is the substitute.